**One bad value in a preferences panel**

Ravi's writing tool has a preferences panel that passes settings to Claude Code whenever the user saves. He worries that one malformed value could wipe out choices saved earlier, so he resends every setting after each save.

His panel calls `applyFlagSettings()` in the Claude Agent SDK for TypeScript. Version 0.3.325 changed it to reject when a value would make Claude Code discard its settings layer. In that case the call applies nothing, and the settings from earlier calls are kept.

On 0.3.325 or later, Ravi should catch the rejection and tell the user that the save failed. Nothing from the rejected call takes effect, including its valid values, so those need to be sent again once the bad value is fixed. The settings from earlier calls don't need resending.